A copywriter at a small outdoor-gear company asks for product descriptions and always gets three fixed versions from a script her colleague wrote: formal, casual and short. For a children's lunchbox and for a climbing harness, the same three angles come back, and half of them miss the buyer.

The orchestrator-workers pattern, shown in the Claude Cookbook's Python recipe "Orchestrator workers" (published December 19, 2024), fits her problem. A central LLM, the orchestrator, reads each request and decides at runtime which variations are worth writing. It hands each one to a worker LLM along with the original task. In the recipe's water-bottle example, the output included a technical specification sheet, a lifestyle-emotional piece and a benefit-practical piece, each aimed at a different audience and context. The developer never listed those variations in advance. The breakdown changes with the input.